Before adding a pause to his polling loop, a developer at a ski rental business checks the project's dependencies. His Rust service has sent Claude a bulk job of equipment descriptions through the Message Batches API, and it should check on the job once a minute.

The pause between status checks uses `tokio::time::sleep`, which requires Tokio's `time` feature. One command adds it:

```
cargo add tokio --features time
```

With that in place, the wait works inside the Anthropic Rust SDK's polling loop, where `batches` is `client.messages().batches()` and `batch` is the value returned by `create`:

```rust
while batch.processing_status != MessageBatchProcessingStatus::Ended {
    tokio::time::sleep(std::time::Duration::from_secs(60)).await;
    batch = batches.retrieve(&batch.id).await?;
}
```

The waiting may go on for a while, since a batch can take up to 24 hours to finish.